Whatever Anthropic writes to your S3 bucket under Enterprise Frontier Safeguards customer-owned storage (beta) gets encrypted by default with a key your own AWS account administers. As created by the setup file, that key has rotation enabled, is single-region, and shares the bucket's account and region. Neither Anthropic nor the access roles appear in its policy. This is the bucket's KMS key, a different key from the customer-managed key attached to a Claude workspace.